**Can I use a passphrase-protected key, in its own file, for the self-hosted Agent Proxy's interception CA?**

Neither part works. The interception certificate authority (CA), which the proxy uses to sign certificates for the hosts that sessions reach, is a single PEM file containing both the CA certificate and its private key. The key must be RSA, unencrypted, and at least 2048 bits long. The certificate has three requirements: it must be a CA (`basicConstraints=critical,CA:TRUE`), it must allow certificate signing, and it must carry a subject key identifier. Give the file's path in `SELF_HOSTED_AGENT_PROXY_CA_FILE`, a required setting, and make sure the proxy's account can read it.